**Q: I've been estimating my Claude API spend in a spreadsheet like it's the dark ages. Surely the Console tracks this somewhere?**

It does. Open the Cost page in the Claude Console at `platform.claude.com/spending/cost` to track what you spend on the Claude API. That's worth doing regularly if you build on the monthly API credits included with a Claude Max, Ultra, or Team plan and want to use fewer of them.

A second page answers a different question. To see the included credits themselves, with their amount and expiry date, go to the **Promotional credits** section of the Billing page at `platform.claude.com/spending/billing`.